**Honestly, half my week is email and meeting prep, not lawyering. Can the tool I'd use on contracts help with that too?**

Anthropic says it can. Its guide "Claude for the legal industry" reports that businesses use Claude for day-to-day knowledge work beyond pure legal work, such as triaging email, prepping for meetings, drafting status updates and other administrative work. The guide describes Claude Cowork, the product for matter-level work across files and apps, as well suited to this multi-app, multi-step overhead. Anthropic's illustration is a single day in which the same tool redlines an NDA (non-disclosure agreement) in the morning, then clears an inbox and preps the next day's deposition in the afternoon.